Which part of the system delivers a renewed token to a running agent? The question comes from a developer whose sandboxed agent drafts practice exams for driving schools, each paying for its own Claude usage.

The schools are connected through Linked billing in the Claude Platform OAuth beta, which gives each one an access token that bills only that school. Delivery has two halves. The developer's back end sends every new access token to code in the sandbox, over a channel that the developer builds. That sandbox code runs as the agent's user and writes the token to disk, in a `credentials` directory with mode `0700`.

Timing matters at the moment of writing: the token placed in the credentials file must have more than 30 seconds left before its `expires_at`. A token with 20 seconds remaining shouldn't be written.